Esc on a background MCP task's question means "answer later" as of Claude Code 2.1.325. Pressing it sends nothing to the server, and the question stays in `/tasks`. The release also improved MCP tasks so that Claude is told when a task is waiting for the user's answer and can point the user to `/tasks`.